Before onboarding his team onto a contract review tool, a deputy general counsel wants to gather whatever facts setup will ask for.

Part 1 of the cold-start interview in Anthropic's Commercial Counsel plugin (`commercial-legal`, in anthropics/claude-for-legal) asks about the team and its incoming work. The skill has Claude ask conversationally, one cluster at a time, and listen for what he volunteers.

About the team: company name and entity type (a Delaware C-corp, an LLC, something else), the size of the contracts team, and who the GC is.

About the work: rough volume; the mix of vendor, customer, licensing and partnership agreements; whether deals run on the company's paper, the other side's or both; whether negotiation is light (minor redlines off a template), heavy (multiple rounds, lawyers on both sides) or effectively clickthrough; and how long a deal takes from first draft to signed.